# Questions from MCP Client Authors About Prompt Content

These answers apply to prompts in the Model Context Protocol (MCP), specification version 2026-07-28. A prompt is a server-defined template whose messages a client retrieves with `prompts/get`.

**What are annotations on prompt content?**
They are metadata attached to a piece of content, covering its audience, its priority and its modification times.

**Which content types can have them?**
All five: text, image, audio, resource link and embedded resource. Annotations are optional, so a client will also see content that has none.

**Do resource links use a special kind of annotation?**
No. A resource link, which is content of type `resource_link` that gives the client a URI to fetch in place of the resource's contents, supports the same Resource annotations as a regular MCP resource. Their purpose is to help the client understand how to use the link.

**Is security validation only about the arguments sent to a prompt?**
It is broader. Implementations MUST carefully validate all prompt inputs and all prompt outputs. The two threats this guards against are injection attacks and unauthorized access to resources.

**Which implementation recommendations fall on the client, and which on the server?**
Handling pagination for large prompt lists is something clients SHOULD do. Validating prompt arguments before processing is something servers SHOULD do. Respecting capability negotiation is a SHOULD for both sides. These three are recommendations, whereas the validation of inputs and outputs for security is a MUST.